Access Transparency has a defined scope. Within what it covers, it records each case of Anthropic personnel accessing your data. One exclusion matters to users of Enterprise Frontier Safeguards (EFS, in beta), which writes Sealed Safety Data (encrypted prompts, responses and model reasoning) to customer-owned storage. On Claude Platform, meaning the Claude API set up in the Claude Console, Access Transparency holds no record for data in customer-owned storage.